The Admin API, which includes the Claude Code Analytics API for daily Claude Code usage metrics, isn't available to organizations on the claude.ai Team plan. The restriction applies to the Team plan organization. If the company has a Claude Console organization, it can use the Admin API with that Console organization.